**Calling the Claude API from a Go application**

Developers whose application is written in Go and needs to talk to Claude can reach the Claude API through a library made for that language. It supplies a client, request types such as `anthropic.MessageNewParams`, and helpers for building messages. That library is the Anthropic SDK for Go, kept in the anthropics/anthropic-sdk-go repository and imported from `github.com/anthropics/anthropic-sdk-go/v2`.